Li Wen sells office furniture and asks for as many leads as possible, picturing a spreadsheet hundreds of rows long. The lead-finder skill in Anthropic's Small Business plugin aims lower on purpose: its target is 40 to 60 companies. The skill's reasoning is that a five-hundred-row scrape looks impressive and then gets ignored. The owner cannot tell which twenty companies to start with, and finding out takes more effort than the original manual process did. By contrast, the skill holds that "Forty researched rows with a reason attached each get worked." What Li Wen can expect is a list in the 40 to 60 range, where each company has been researched and carries a reason for being there.